An IT lead gets a ticket from a Java team: the first time a developer rolled the mouse wheel in Claude Code inside the JetBrains IDE terminal, a hint about a scrolling bug appeared. The team runs version 2025.2 and asks whether anything needs fixing.

The ticket concerns Claude Code's fullscreen rendering, the research-preview mode that handles mouse scrolling in the app. In 2025.2, the JetBrains IDE terminal has scroll-wheel bugs that produce spurious arrow keys and wrong-direction events. Claude Code detects these at runtime and mitigates them automatically, so the developers have nothing to configure. The hint they saw is what Claude Code shows on the first scroll when it detects the bug.

For the best scroll experience, the lead upgrades the team's IDE to 2025.3 or later. Setting `CLAUDE_CODE_SCROLL_SPEED` would not help, since Claude Code ignores that variable in the JetBrains IDE terminal.